`fallback_credit_token`, the value that a Claude refusal returns so that a retry on another model costs less, is tied to caller identity on certain cloud platforms. This applies on Claude Models on Google Cloud (Google managed), Amazon Bedrock, and Amazon Bedrock (bedrock-runtime). The reason is that none of them has workspaces. Fallback credit is a Messages API beta on all three.